**Q: One answer from my Claude Message Batch ends mid-sentence, yet my Rust code saw no error for it. How do I catch these?**

Look at the stop reason. In the Anthropic Rust SDK, a `MessageBatchResult::Succeeded` result can still carry a message that was cut off or refused, so the variant alone doesn't tell you that the text is usable. Inspect `result.message.stop_reason`, read the text when it is `Some(StopReason::EndTurn)`, and send every other value down a separate path:

```rust
if let MessageBatchResult::Succeeded(result) = line.result {
    match &result.message.stop_reason {
        Some(StopReason::EndTurn) => println!("{}", result.message.text()),
        other => eprintln!("Stopped: {other:?}"), // such as refused or cut off
    }
}
```

`StopReason` is imported from `anthropic::types::messages`, and `line` is one item read from `batches.results(&batch.id)`.